Legacy ZDR (legacy zero data retention) on Claude in Microsoft Foundry is enabled by Anthropic one Azure subscription at a time. Unless Anthropic has turned it on for the subscription in question, it is off. Zero data retention held elsewhere doesn't transfer: neither ZDR on a Claude Console organization nor ZDR on a different Azure subscription carries over to that subscription's Foundry calls.